The `agent` argument of `sessions.update()` carries tool and MCP server changes for an existing session in Claude Managed Agents (beta). In Python, `tools` and `mcp_servers` are keys nested inside that argument:

```python
client.beta.sessions.update(
    session.id,
    agent={
        "tools": [{"type": "mcp_toolset", "mcp_server_name": "linear"}],
        "mcp_servers": [{"type": "url", "name": "linear", "url": "https://mcp.linear.app/sse"}],
    },
)
```

The call requires an `idle` session, meaning that the agent has stopped working and awaits input. Each array supplied replaces the session's current one entirely, so this example leaves the session with the Linear toolset as its only `tools` entry.